Throughput isn't the worry for a bedtime-story app. Its developer expects to hit the monthly spending ceiling well before any per-minute limit, and he scans the request form in the Claude Console for a box to ask for a higher ceiling. There is none.

On Claude Platform on AWS, the monthly spend cap belongs to the usage tier, and both are requested in free text on the **Request higher limits** form. The field **What are you building, and why do you need higher limits?** is where he describes the app, gives his reason, and states that he needs a higher tier or spend cap. If one of the chosen models needs token numbers different from the others, those go in the same field. **Expected monthly spend** is separate and takes a whole number of US dollars, such as 4000.